A regional sales manager likes the idea of an assistant that can do things rather than only draft them, but he asks a pointed question: will it start editing his reps' records or emailing customers on its own initiative?

Version 2.0 of Anthropic's Sales plugin, in the anthropics/knowledge-work-plugins repository, separates two cases. When the user asks, its skills can update CRM records, create email drafts or send email, post to chat and book meetings. These actions stay within the permissions of each connector, the link to a tool such as the CRM or calendar. Changes that a skill suggests on its own are handled differently: they are shown to the user first, with the evidence behind them. A rep who asks for a meeting to be booked gets it booked, while a record change the skill proposes unprompted appears for review.